**`from_model`, `to_model` and `requested_model` in Claude Code PreModelSwitch input**

`from_model`, `to_model` and `requested_model` are input fields that Claude Code (v2.1.251 or later) passes, alongside the common hook input fields, to a PreModelSwitch hook, which runs before a requested model switch is applied. `from_model` is the model ID being left. `to_model` is the model ID being entered, and the hook's matcher is compared against that model's canonical name. `requested_model` records what the request itself named: an alias like `opus`, a full model ID, or `null` for the default model. Running `/model opus` in a Sonnet 5 session produces:

```json
{
  "from_model": "claude-sonnet-5",
  "to_model": "claude-opus-5",
  "requested_model": "opus"
}
```